**Troubleshooting a grant report drafted in Claude for Nonprofits**

These entries cover the `/grant-reporting` skill in the Claude for Nonprofits plugin for Claude Cowork.

**The draft contains text in brackets.** Those are placeholders, which mark a figure or explanation that your documents don't include. The skill delivers a draft in the funder's form with a source for every figure. You then add the missing figures, write the explanations yourself, and submit the report.

**There are more gaps than you expected.** Confirm that Claude has all four inputs: the funder's report form or template, the award letter or grant agreement, outcomes for the reporting period, and spending by budget line.

**You aren't certain that a number is right.** Every figure should match your program and financial records, so compare them before submitting.

**An outcome missed its goal, or a budget line was overspent.** Speak with your program officer before you submit the report.

**The draft states something you never told Claude.** Ask Claude for the source. This is one of three questions to put to any draft before sending it:

1. Does every figure and claim have a source that you can check?
2. Is there a bracketed placeholder wherever a figure, name, or date is missing?
3. Is any fact stated that you didn't provide?

**You've finished the review and need a next step.** Three choices are open: use the draft, revise it, or start over. The same review also serves for other writing, such as a board update or a job posting.